**Comparing Four Zoom MCP Tools: Inputs and Uses**

The zoom-mcp skill of the partner-built Zoom plugin, in Anthropic's knowledge-work-plugins repository, shows four Zoom MCP server tools for retrieving transcripts and summaries. Two find meetings or recordings across a date range, and two fetch material for a single meeting.

| Tool | Inputs in the skill's examples | Preferred for |
|---|---|---|
| `search_meetings` | `q`, `from`, `to`, `page_size` | Searching by topic or what was discussed, followed by `get_meeting_assets` |
| `recordings_list` | `userId`, `from`, `to`, `page_size` | Listing recordings by user or date |
| `get_meeting_assets` | `meetingId` | Inspecting all meeting-linked assets |
| `get_recording_resource` | `meetingId` | Fetching one meeting's recording-oriented resources |

**The finders.** Both examples write `from` and `to` as dates such as "2026-03-01". They differ in the first input. `search_meetings` takes a search query in `q`, after which the user chooses a meeting from the results and retrieves its assets. `recordings_list` takes a `userId`, which the example sets to "me".

**The fetchers.** The parameter name `meetingId` is shared, but the accepted values differ. `get_meeting_assets` takes a meeting ID or UUID, while `get_recording_resource` takes a meeting UUID or a recording ID.

Their content differs too. The asset bundle from `get_meeting_assets` can hold AI summary or recap-linked content, recording references, linked documents and whiteboard links, and the skill cautions against hardcoding its exact field names without checking a current live response. `get_recording_resource` serves needs such as transcript timelines, summary segments, next-step segments, playback URLs and recording metadata.